A math tutor who is already logged in to a tutoring marketplace adds its connector in Claude and clicks **Continue with Claude**. Two conditions are now true at once: she has a session, and Claude's request includes `idp_hint=claude`. Which one decides?

Order does. For signing in with Claude, a beta service that can change, the authorization server uses the first case that fits:

1. The person is logged in to the product: skip to the permission screen, where they allow Claude to access their account.
2. The request has `idp_hint=claude`: send the sign-in request to `auth.claude.com`, or show the optional Continue with Claude page first, acting on the parameter once per saved request.
3. Neither: show the login page.

The tutor matches the first case and sees the permission screen. The marketplace may instead choose to treat her as logged out.